**How do I tell when it's time to fix lots of small things at once instead of one thing per round?**

I'm tuning a Claude-powered app against an eval and have just sorted my leftover failures by cause.

Look at the shape of those categories. The move you're describing is a breadth pass: drafting minimal coverage for every uncovered dimension in parallel and applying it together. It fits when both of these hold:

- About a dozen dimensions show up, each contributing two or fewer failures.
- None of those dimensions has any coverage in the artifact you are tuning.

The second condition matters. If the content is already in the artifact and the model didn't reach it, that is a structural problem, and the fix is reorganizing the artifact rather than adding more content.